**Picking the model behind auto mode's checks in Claude Code**

Kofi maintains developer tooling at a logistics company. His team uses Claude Code in auto mode, the permission mode in which a classifier checks tool calls. He has two complaints. He wants to choose which model does the checking, and in very long conversations every checked tool call gets denied.

Claude Code 2.1.302 addressed both, on different sides of the classifier. It added the environment variable `CLAUDE_CODE_AUTO_MODE_MODEL`, which chooses the model that the client-side auto mode classifier uses. The variable does not change the model for server-side auto mode, so it helps Kofi only where the classifier is client-side.

The long-conversation fix concerns the server-side classifier. From 2.1.302, a conversation too long for the safety check is compacted, instead of every checked tool call being denied.